**Q: Our identity team makes directory changes without telling us. In Claude for Government, would we hear about it if the sync altered an admin's account? Also, one of our sync tokens says "Needs replacing."**

For certain changes, yes. Release 2026.11.24.1 added emails to tenant administrators when directory sync (SCIM) changes the address of a tenant administrator or Primary Owner, or turns a tenant administrator's account off or on. The label on your token comes from the same release, which added a **Needs replacing** mark on the **Identity and access** page. It appears on SCIM tokens whose creator is no longer an active tenant administrator, so the person who created your token no longer has that status.